Hoping to avoid extra model calls, the author of an interactive-fiction editor on `claude-mythos-5-2` tried using a size check to learn which pieces of Claude's reasoning were lost after a writer revised chapter one.

Token counting on the Claude API can't supply that list. With `prefix_mismatch_behavior` set to `"drop_block"`, thinking blocks that fail the prefix check (because content before them changed) are dropped and excluded from the total, and the response has no `input_transformations` to name them.

The list comes from a Messages request sent with `"drop_block"` and the header `anthropic-beta: thinking-binding-controls-2026-08-01`. Its response has the array beside `usage`, where each dropped block gets an entry:

```json
{
  "type": "thinking_dropped",
  "path": "messages.1.content.0",
  "reason": "prefix_binding_mismatch"
}
```

Use token counting for the size without the dropped blocks, and the Messages response to identify them.